**The `thinking` parameter under retention arrangements**

`thinking` on Claude's `/v1/messages` endpoint is fully eligible for zero data retention (Legacy ZDR and Enterprise Frontier Safeguards ZDR, in beta) and for HIPAA readiness. Adaptive thinking has the same two "Yes" ratings. Thinking titles, requested with `display: "titles"` and a beta header, are narrower: they keep ZDR eligibility but have none for HIPAA. Under Legacy ZDR, a "Yes" extends to a Covered Model (one that otherwise requires 30-day retention) only if your organization qualifies to use that model under Legacy ZDR.